**`tool_addition`: added custom tools can run async**

A `tool_addition` block defines a tool in the middle of a conversation on the Claude Messages API. When that tool is a custom tool, its calls can be async: answer one with a `tool_result` whose `status` is `"running"`, then send another `tool_result` for the same call later. The opposite block, `tool_removal`, withdraws a tool, but a call already made to it keeps accepting these late results. Requests with running or late results still need the wait tool available after the last message.